# Worked example: tracing environment keys through the Compliance API

A platform team wants to see which environment keys were generated and which were later revoked. "Environment key" is the Claude Console's term, while the Compliance API calls the same thing an environment access token. The team filters the activity feed to the two token events:

```
GET /v1/compliance/activities?activity_types[]=environment_token_minted&activity_types[]=environment_token_revoked
```

A page can hold fewer than `limit` activities while `has_more` is `true`, so the team keeps paging until `has_more` is `false`.

An `environment_token_minted` record means a token was generated. It names the environment the token grants access to in `environment_id`, the token in `token_id`, and any name given at generation in the optional `token_name`. An `environment_token_revoked` record means a token was revoked, and it carries `environment_id` and `token_id` but no `token_name`. Pairing the two on `token_id` in Python gives the tokens with no revocation among the fetched records:

```python
def without_revocation(activities):
    revoked = {a["token_id"] for a in activities
               if a.get("type") == "environment_token_revoked"}
    return [
        (a["environment_id"], a["token_id"],
         a.get("token_name"), a.get("workspace_id"))
        for a in activities
        if a.get("type") == "environment_token_minted"
        and a["token_id"] not in revoked
    ]
```

Some rows show `None` for `workspace_id`. On both token events this optional field is the tagged ID of the workspace given at generation or revocation. An unset value means that none was given, which stands for the organization's default workspace, if any.

To add context, the team also fetches `environment_created`, `environment_updated`, `environment_archived` and `environment_deleted`. Every one of these carries a tagged `environment_id`, so the token rows can be placed on the timeline of the environment they belong to.